**Env vars are our convention for secrets. Fine for a linked customer's token too?**

*I planned to inject `ANTHROPIC_AUTH_TOKEN` into each tenant container and let the Anthropic SDK find it. The base image might also define `ANTHROPIC_API_KEY`.*

In that setup the key would take over. An SDK client that reads the token from `ANTHROPIC_AUTH_TOKEN` sends `ANTHROPIC_API_KEY` in its place when both are set, and the request is then no longer limited to one customer.

Pass the customer's access token as the client's authentication token when you build the SDK client. Such a client sends only the token, so a stray key stays off the request. You should still unset the key in those containers. This applies to Linked billing, the Claude Platform OAuth beta feature that gives each customer a token billing only them.